**A local MCP server stopped in Chat or Cowork**

Someone who added a local MCP (Model Context Protocol) server under Settings > Developer in Claude Desktop may have seen it stop after an update, with a notice about it. The organization's rules for such servers used to cover Code alone. Since v6.6395.0, released 2026-11-17, they have covered Chat and Cowork as well. The rules in question are Claude Code's managed `allowedMcpServers` and `deniedMcpServers`.